**Q: I'm new to Anthropic's knowledge-work-plugins repository on GitHub. Does the Zoom plugin have anything about keeping a mobile app from getting huge once Zoom is added?**

Yes. The Zoom plugin, found at `partner-built/zoom-plugin` in that repository, includes a guide titled SDK Size Optimization. It explains how to reduce a mobile app's binary size when integrating the Zoom Meeting SDK or the Zoom Video SDK on iOS and Android, since these SDKs add significant size to an app. The techniques it presents are ones Zoom recommends, drawn from Zoom's official developer forum and blog, and the goal is a smaller download. The guide lists two skills as needed, each for iOS and Android: **zoom-meeting-sdk** and **zoom-video-sdk**.